`POST /v2/chat/users/me/messages` is the Team Chat API call that a user-type Zoom Team Chat integration uses to send messages, which then appear as sent by the user. The request is made with a bearer token. Before calling it, the integration implements the OAuth code flow. The Zoom plugin's Team Chat get-started guide, in Anthropic's knowledge-work-plugins repository, covers both actions in Step 3A and refers readers to `examples/oauth-setup.md` and `examples/send-message.md`.

```
POST /v2/chat/users/me/messages
```